Thinking and the visible answer share a single token limit in a Messages API request. Since `claude-haiku-5-5` may think before answering, a limit sized only for the reply would not account for the thinking. The parameter that sets this combined cap is `max_tokens`. The Rust MCP (Model Context Protocol) client from the 2026-07-28 tutorial uses `claude-haiku-5-5` and allows 10000 tokens so that both fit, through this constant:

```rust
const MAX_TOKENS: u32 = 10000;
```